Every deploy restarts the workers behind a library's reference-desk chatbot. The message history reloads perfectly from the database, yet each resumed chat reports `system_and_tools_changed`, because startup code builds a fresh prompt and a fresh tool list.

That pattern, kind `multiple`, comes from the Claude API's prefix check, which confirms that nothing before a replayed `thinking` block has changed. It means both `system` and `tools` were re-rendered while `messages` stayed untouched. A restart or resume that re-derives both causes it, as does a connector that lands on the second request, so startup, resume and reconnect paths are the places to inspect.

Saving messages alone is not enough. The chatbot should save the prompt text and tool definitions with each conversation and replay that stored text after a restart. It should do the same across a model switch, which is not a point where re-rendering is allowed.